**Can two clients with different fallback lists use the same state object?**

*One lists three models, the other only one. I figured the state remembers the model name.*

It remembers a position, not a name. In the client-side refusal fallback middleware (beta) of the Claude SDKs, a `BetaFallbackState` holds an index into the fallback list, marking the entry that took over after a refusal. Using a state with a shorter list raises an error. If the state points at the third entry of your three-model list, the one-model list has no such position.

The same applies to an index that you stored and set on a new state after removing entries. Give each list its own states, and start from a new `BetaFallbackState` when the list gets shorter.